# Audit telemetry from Office agents: what a custom collector holds

Office agents, the Claude add-in that works inside Microsoft Office applications, can send its full audit telemetry to an OpenTelemetry (OTEL) collector that the customer runs. An organization that does this decides for itself how long the data is retained, how it is encrypted, and how it feeds a SIEM or observability platform. The option is open to Claude Enterprise organizations and to direct-provider deployments on Amazon Bedrock, Google Vertex AI, or a gateway.

The unit of export is the user turn. Every turn yields a trace shaped as a tree of spans, the individual records within a trace, which cover the prompt, model calls, tool executions, file uploads, and context compaction events. File upload spans appear only for users signed in with a Claude account, not on direct-provider deployments.

Span attributes arrive complete. Anthropic neither redacts nor filters any of them, so prompt text, tool inputs and outputs, document URLs, and filenames all reach the collector, and the data belongs to the organization. One thing is left out of the spans: the text of the assistant's response.

Metrics follow a different path. Counters in the `office_agent.*` namespace route only to Anthropic and never reach a custom collector. The information is still recoverable, because each counter increment is also recorded as a span event on whichever span is active, which places the same signals inside the organization's traces.

Configuring a custom endpoint redirects spans instead of copying them. Once the endpoint is set, telemetry goes exclusively to the organization's collector, and spans are not dual-sent to Anthropic.